**Our handler treats every `invalid_request_error` from the Compliance API as a malformed request. Is that safe?**

No, because two different statuses share that type. A 400 Bad Request carries `invalid_request_error`, and so does a 409 Conflict. With a 409 the request was well-formed and authorized; it failed because it clashes with the state the resource is in right now. Deleting a classic project that still has chats attached is one example.

A handler that looks only at `error.type` will label those conflicts as bad input. Branch on the HTTP status code: when it is 409, resolve the conflicting state, such as removing the attached chats, and then send the request again.